Priya, a paralegal, has opened claude.ai for the first time and sees a mostly empty screen with a text box. A colleague mentioned extra things the chat can do, but Priya cannot tell where they are hidden.

In the Claude chat interface, a conversation begins when she types her prompt, meaning the message she wants Claude to respond to, and then clicks the submit button. The extras her colleague described are reachable in two ways. She can click the "+" button, which sits in the lower left, or she can type "/". Either action lets her view additional options and commands. Priya might use the "+" button when her hand is on the mouse and the "/" key when she is already typing.